Some users try to take advantage of a model's weak points so that a support bot says something inappropriate. In a Claude customer service deployment, methods such as input validation and harmlessness screens counter those attempts, and this work is called mitigating jailbreaks. A different goal is keeping Claude in the same style and character throughout a lengthy, complicated conversation. The guardrail for that is increasing output consistency.